# Worked Example: Moving Money & Banking in an Intro to Macro Course

An economics professor keeps reshuffling the middle of a fifteen-week introductory macroeconomics course. She attaches her syllabus in a Claude chat and asks Claude to map which topics actually depend on which, and to show where she has flexibility and where the sequence is locked. She ends the request with one more sentence: "If I click a topic, tell me if there's another common way to order it."

**The first map.** Claude responds with a dependency map, a graph of prerequisites. Weeks are laid out by tier and connected with arrows. Each is labeled locked, moderate or flexible, and color distinguishes the locked weeks from the movable ones.

**The trial move.** She wants to teach Money & Banking earlier but does not want to commit without seeing the cost. She names the move:

```text
Redraw the map with Money & Banking in Week 4 instead of Week 8. Show me what downstream topics lose a prereq.
```

Claude redraws the map with the topic in its new week. Any topic that loses a prerequisite under the new order lights up, so she can judge the change before adopting it.

**The final schedule.** After settling on an order, she asks for the syllabus itself:

```text
Write the revised schedule based on the reorder we landed on. Week by week, with chapter mappings.
```

Claude writes the week-by-week syllabus following the order reached in the graph, with chapter mappings, in a form ready to hand to students. She can also ask Claude to deliver the revised syllabus as a document.